Claude Code managed settings are an administrator policy that governs Claude Code. They are separate from an organization's Claude Desktop configuration. A guide for Claude Desktop on third-party (3P) can ask the administrator to put a key or an environment variable into these settings. The target of that deployment is whichever machine the guide names: a device, an SSH host, or a Windows Subsystem for Linux (WSL) distribution.